Seven questions replace a one-line check for an AI training clause in a SaaS contract. Claude works through whether rights are granted explicitly, whether they are granted implicitly via policy, which anonymization standard applies, whether competitive contamination is possible, the scope and durability of any opt-out, who owns outputs, and the downstream regulatory chain. This AI/ML data rights decision procedure belongs to Anthropic's saas-msa-review skill (commercial-legal plugin, claude-for-legal repository), which ranks the topic as the #1 emerging negotiation point in SaaS contracts.